**Q: Claude Code cross-session sends: what's the difference between `reply target is a symlink` and `cannot vet reply target`?**

Both follow `Refusing to send:` when Claude Code declines to deliver a message to another of your sessions on the same machine. With `reply target is a symlink`, a symbolic link occupies the target session's socket path, and Claude Code won't deliver through it because the link could redirect the message to an endpoint that session didn't create. With `cannot vet reply target`, Claude Code was unable to inspect the path at all, for instance because reading it hit a permission error. Nothing is sent in either case. If the symlink refusal keeps recurring for one session, get its socket path from the `Peer address` row in `/status` and find out what created a link there.